**Architecture interview: adding fallback to an agent**

*Interviewer: Your team builds an agent that files bug reports through tools. When a safety classifier declines a request, you want the Claude API to retry on another model. What do you use?*

Candidate: Server-side fallback, set through the `fallbacks` field. My first check is where the agent runs. The feature is a Messages API beta, offered on the Claude API and on Claude Models on Google Cloud (Anthropic managed). An agent built on Managed Agents doesn't have it and must handle the refused turn another way.

*Assume the Messages API. What comes next?*

Every request needs a beta header value, `server-side-fallback-2026-07-01` or `server-side-fallback-2026-06-01`. The model must also be one of the ten listed: Claude Opus 5.6, 5.5 or 5, Claude Sonnet 5.6 or 5.5, Claude Mythos 5.2 or 5.1, or Claude Fable 5.2, 5.1 or 5.

*The tool loop is the SDK's beta tool runner. Does that matter?*

It does. That runner uses a message thread unless configured otherwise, and the API might skip a fallback model on a thread. I wouldn't assume that every model I name gets its turn.

*The bug-report tool is defined with strict tool use.*

Then a refusal can come back with no further fallback attempt. Structured outputs carry the same limit, so the agent still needs a path for a `stop_reason` of `refusal`.

*Last one: Resumable Messages is on, and a fallback happens while text is being written.*

The fallback model doesn't pick up at the break. It writes the interrupted text again from the start, and the display code has to allow for that.